An IT manager at a foundry wonders whether his team is tied to spreadsheets, and whether a record type nobody asked about can be left out of the combined plant file. The consolidated dataset contract of the claude-for-manufacturing plugin answers both. The dataset is one queryable working file, and its v1 format is an Excel workbook holding one tab per entity. The writer, meaning whatever produces the file, is swappable; what is fixed is the shape of tabs and columns, because that shape is the contract. Dropping a record type is not allowed: if the `data-consolidate` skill pulled it, it gets a tab. The contract gives the reason from its own history: "A pulled input with no tab is how inventory went missing the first time this file was written."